**Q: Any example of a really obvious failure caught by the LLM judge in the Claude Cookbook RAG guide?**

Yes, from the recorded summary-indexing run (the guide's Level 2 pipeline) in the July 2024 "Retrieval augmented generation" guide, where Claude 3 Haiku generated answers and Claude 3.5 Sonnet judged them. One generated answer contained the placeholder text `[RESULT_ACCURACY]`, `[RESULT_COST]` and `[RESULT_RESPONSE_TIME]` where actual values belonged. It also described two metrics wrongly: it said "average time" when the reference said "95th percentile response time", and "total cost" when the reference said "cost per request routing". The judge acknowledged that the answer correctly identified accuracy, cost and response time as the things measured, but it marked the answer incorrect.